**Briefing: where the ai-governance-legal practice profile lives**

The cold-start-interview skill in Anthropic's ai-governance-legal plugin (claude-for-legal repository) exists to capture how one AI governance team works: the company's place in the AI supply chain, the regulations that actually apply, its red lines for AI use cases and its standard for a good impact assessment. The result, called the practice profile, goes into the plugin config so that all the plugin's other skills share one understanding. Three files named CLAUDE.md are involved, each with its own role.

**The template.** `${CLAUDE_PLUGIN_ROOT}/CLAUDE.md` provides the section scaffold that the skill follows when composing a profile.

**The config copy.** `~/.claude/plugins/config/claude-for-legal/ai-governance-legal/CLAUDE.md` is where the completed profile is written, and the skill creates any parent directories that are missing. This is also the file it inspects on startup. An absent file begins the interview. A `<!-- SETUP PAUSED AT: -->` comment leads to an offer to resume from that section. Leftover `[PLACEHOLDER]` markers without a pause comment lead to a choice between starting fresh and picking up where the placeholders begin. A fully populated file means setup is skipped unless the user passes the `--redo` flag.

**The old cache copy.** `~/.claude/plugins/cache/claude-for-legal/ai-governance-legal/*/CLAUDE.md` is an older location. Migration depends on two conditions: a populated file free of `[PLACEHOLDER]` markers is present there, and no file is present at the config path. When both hold, the skill copies the file forward and reports to the user what it migrated.